Claude Science on your own computer gives Claude both Python and R with common packages. R is downloaded the first time you use it. When a task needs more, Claude can install other Python, conda, CRAN, and Bioconductor packages, and code can download them when **Use the internet while making files** (in some accounts, **Allow network egress**) is on. Bioconductor data packages, such as GO.db, don't work there yet. Code run directly on Windows has tighter limits: conda packages and the built-in R don't work yet.